### Claude Code's `Unable to connect to API` family of messages

`Unable to connect to API` covers cases where Claude Code's TCP connection to the API failed or never completed. For common error codes, the message states the kind of failure and keeps the code in parentheses:

```text
Unable to connect to API. Check your internet connection
Connection refused — a firewall or proxy may be blocking it (ConnectionRefused)
Can't reach the API server — check your internet or DNS (ENOTFOUND)
No internet route — check your connection or VPN (EHOSTUNREACH)
Couldn't connect through your proxy (ERR_PROXY_TUNNEL) — the proxy refused the tunnel: check its credentials and that it allows this host
Connection dropped (ECONNRESET)
Request timed out. Check your internet connection and proxy settings
```

The first and last lines carry no code.